After an afternoon of installs, a research software engineer wants proof that the packages load and that the graphics card is visible before telling the lab the server is ready. The environment reference in the scvi-tools skill of Anthropic's Bio-Research plugin verifies an installation with a short Python script. It prints the `__version__` of scvi, scanpy and torch, then checks `torch.cuda.is_available()`:

```python
import scvi
import torch
import scanpy as sc

print(f"scvi-tools version: {scvi.__version__}")
print(f"scanpy version: {sc.__version__}")
print(f"PyTorch version: {torch.__version__}")
print(f"GPU available: {torch.cuda.is_available()}")

if torch.cuda.is_available():
    print(f"GPU device: {torch.cuda.get_device_name(0)}")
    print(f"GPU memory: {torch.cuda.get_device_properties(0).total_memory / 1e9:.1f} GB")
```

The last two lines run only when a GPU is available. `torch.cuda.get_device_name(0)` returns the device's name, and `torch.cuda.get_device_properties(0).total_memory` returns its memory, which the script divides by 1e9 to display in GB.